# How Claude Code Connects Through an Enterprise Network

Corporate networks often route outbound traffic through a proxy server, issue certificates from a custom Certificate Authority (CA), or require mutual Transport Layer Security (mTLS), in which the client presents a certificate as well. Claude Code handles all three through environment variables.

## When the values are read

Claude Code reads variables exported in the shell a single time, at startup. Export them first and launch Claude Code afterward, since a session that is already running does not see later edits to the shell environment.

## Where the values can live

The shell is one place. `settings.json` is the other, and it can hold the same proxy, CA and client certificate variables, although limits apply in cloud sessions and in Desktop sessions.

Signing in to a remote MCP (Model Context Protocol) server also uses these values: Claude Code applies the proxy, CA and client certificate variables to the sign-in requests it sends. The `claude mcp login` command needs them in the shell, in `~/.claude/settings.json`, or in a managed settings file. Project settings and local settings are not the place for them.

## The standard proxy variables

`HTTPS_PROXY` is the recommended variable, and `HTTP_PROXY` covers the case where HTTPS is not available. SOCKS proxies are not supported.

```bash
export HTTPS_PROXY=https://proxy.example.com:8080
export HTTP_PROXY=http://proxy.example.com:8080
```

`NO_PROXY` names the requests that skip the proxy. Entries may be separated by spaces or by commas, and a lone asterisk exempts every request:

```bash
export NO_PROXY="localhost 192.168.1.1 example.com .example.com"
export NO_PROXY="localhost,192.168.1.1,example.com,.example.com"
export NO_PROXY="*"
```